**Who renews the AWS token when my long-running worker keeps calling Claude?**

*I'm on an EC2 box using Workload Identity Federation through AWS STS. The identity token is short-lived, so do I need my own timer to fetch new ones?*

No timer is needed if you give the Anthropic SDK a token provider. Your code calls the STS `GetWebIdentityToken` API with `https://api.anthropic.com` as the audience, and the resulting token goes into the SDK's federation credentials. In Python the option that receives it is `identity_token_provider`. Where an SDK's option takes a provider rather than a fixed value, the SDK calls STS again on each refresh of its Claude API credentials. Keep the audience set to `https://api.anthropic.com` in every STS call that the provider makes.